Amara scripts her company's GitHub branch settings through GitHub's API. Reviewing the script, she asks whether something else could post a check with the same name and satisfy the merge gate.

For Claude Approvals, the pull request check that reports who still has to approve, that depends on the required check's source. When **any source** is allowed, GitHub accepts a check named **Claude Approvals** from elsewhere. The source should be set to the Claude app.

Through GitHub's API, she identifies that app by its ID, `1236702`. The field differs by the kind of rule:

* In a ruleset, the ID goes in `integration_id`.
* In a branch protection rule, the ID goes in `app_id`.

Someone adding the required check by hand selects the Claude app that reported it.